Suppose a member changes an external invitation to a Claude artifact from `commenter` to `reader`. In Anthropic's Compliance API feed at `GET /v1/compliance/activities`, the old level, `commenter`, is reported in `previous_role`, and the new one, `reader`, in `role`. If an account outside the organization had already accepted, its tagged user ID is in `invitee_user_id`; for a still-pending invitation that field is missing. All three fields belong to the `claude_artifact_invite_role_updated` activity.